Claude Opus 5.5 at medium effort served as the unoptimized baseline in the Claude Cookbook's Claude API latency guide of November 2, 2026. Across 154 insurance tasks with simulated tools, averaged over three rounds, it scored 99.0% correct. A task took 6.1s at p50 (median) and 11.3s at p90 (90th percentile). The first visible token came at 0.56s p50 and 0.70s p90. Each task used 3.5 calls and 861 output tokens and cost $0.2512. Latency changes with service conditions, so these results may not replicate.